The Source category of Claude Desktop on 3P's managed configuration holds six bootstrap keys, which relate to the bootstrap server that can return configuration keys to the app. They are `bootstrapEnabled` (Use bootstrap config), `bootstrapUrl` (Bootstrap config URL), `bootstrapOidc` (Bootstrap OIDC parameters), `bootstrapHeaders` (Bootstrap request headers), `bootstrapHeadersHelper` (Bootstrap headers helper script) and `trustBootstrapDelivery` (Trust bootstrap-delivered settings). Not one of the six carries the Admin Console badge.